**Defining a Claude Managed Agents agent in a file with the `ant` CLI**

*New here. I've got the self-hosted server up under Docker Compose. What's the quickest way to get an agent onto it?*

Describe the agent in a Markdown file and apply it. Save this as `quickstart-agent.md`:

```markdown
---
name: Quickstart agent
model: claude-opus-5-6
tools:
  - type: agent_toolset_20260401
---

You are a helpful assistant.
```

The YAML front matter between the `---` lines sets the name, the model and the tools list, and the body text comes after it. In a terminal where `ANTHROPIC_BASE_URL` points at your server and `ANTHROPIC_API_KEY` holds the server API key, create the agent:

```bash
ant apply --yes quickstart-agent.md
```